**After we split our OAuth endpoints between the public host and a Claude Platform MCP tunnel, which requests still arrive at the public host? Just trying to picture the traffic.**

Only `/authorize`. That endpoint faces the user's browser, so it stays on the public hostname you already have, which your source-IP allowlist already includes.

Everything Anthropic's back end needs travels through the tunnel: `/token`, `/register` and the discovery documents. This arrangement, called the split-endpoint setup, lets OAuth work without allowlisting Anthropic's egress ranges on your authorization server. It depends on a proxy route for the authorization server and on discovery metadata that advertises the two hostnames. MCP tunnels on Claude Platform are a research preview feature.